Gabriel's migration agent hands pieces of work to subagents. After he resumes a session on a second server, the main conversation is back but none of the subagent transcripts were restored, although his database holds them.

His Claude Agent SDK `SessionStore`, the adapter that mirrors transcripts to external storage, is missing the optional `listSubkeys` method. The SDK calls it during resume to discover subagent transcripts, which are stored under keys carrying a `subpath` such as `subagents/agent-<id>`. If the method is undefined, only the main transcript is restored. Gabriel adds it with this TypeScript signature:

```typescript
listSubkeys?(key: {
  projectKey: string;
  sessionId: string;
}): Promise<string[]>;
```

A Python adapter implements the same thing as `async def list_subkeys(self, key: SessionListSubkeysKey) -> list[str]`.